**Shared network settings, with one call that differs**

An auction site's description writer needs the same low-level request settings on all of its Claude calls, except a nightly job that needs different ones. The current workaround is two clients, each with a wrapper around `fetch` that injects the settings.

The Anthropic TypeScript SDK (`@anthropic-ai/sdk`) accepts a `fetchOptions` object holding `RequestInit` options, the options that `fetch` takes. It leaves the `fetch` function itself in place and can be set on the client or on a single request; request-specific options override client options.

```typescript
const client = new Anthropic({
  fetchOptions: {
    // `RequestInit` options for every call
  }
});

await client.messages.create(
  {
    max_tokens: 1024,
    messages: [{ role: "user", content: "Describe this lot" }],
    model: "claude-opus-5-6"
  },
  { fetchOptions: { /* overrides for this call */ } }
);
```

Proxies use `fetchOptions` too, with options that depend on the runtime: Node.js, Bun and Deno each take a different one.